The background tool filter in Claude Code applies to subagents that run in the background, which is the default. It keeps all MCP tools and a set list of built-in tools such as `Read`, `Bash`, and `Edit`, and removes most other built-in tools, whether they are inherited or listed in the `tools` field. A background subagent shouldn't rely on those other tools. The removal reports no error unless it leaves the `tools` list resolving to nothing.